**I'm new to this. I already type instructions to Claude every day, so when would I bother making a Skill instead?**

Make one when you have procedures or expertise that you'll need repeatedly. According to Anthropic's "Skills explained" guide of March 5, 2026, prompts, the natural-language instructions you give during a conversation, are reactive and ephemeral. They suit one-time instructions, immediate context and conversational back-and-forth. Skills are folders of instructions, scripts and resources, and the guide calls them proactive, meaning that Claude knows when to apply them, and persistent across conversations. The guide also recommends using both: Skills provide the foundational expertise, and prompts add specific context and refinement for each task.